**Building a dashboard with a "next run" column for our Claude Managed Agents deployments. Do I need a cron parser to compute it?**

For a newly created deployment, the API does that work. The response to a CreateDeployment request (`client.beta.deployments.create` in the Python and TypeScript SDKs, beta) includes `schedule.upcoming_runs_at`, which gives the next fire times. Send a schedule such as this one, and read those times from the `schedule` object that comes back:

```json
{ "type": "cron", "expression": "0 20 * * 5", "timezone": "America/New_York" }
```

The same response contains two other fields that suit a dashboard: `status` and `paused_reason`. `upcoming_runs_at` is nested under `schedule`, so read it from there.